**Overbuilding and under-customizing compared: two AI adoption mistakes seen at Miro**

Anthropic asked Kate Hostetler, Senior Product Marketing Manager at Miro, what patterns she notices in how Miro's teams adopt AI. The conversation concerned Claude Cowork, the Anthropic product that lets Claude work with local files and finish tasks autonomously. Hostetler said the mistakes tend to fall at one of two extremes.

| | Overbuilding | Never customizing |
|---|---|---|
| What the team does | Piles on skills and automations | Uses Claude as a personal chatbot |
| What is missing | Maintenance | Shared skills, projects, scheduled tasks and artifacts |
| How it shows | Skills contradict each other, or are so long or detailed that their contents are unknown | Claude is never really adapted to the team |
| Result, in Hostetler's view | "That clutter makes Claude less reliable, not more." | The team sees only a fraction of the value |

For overbuilders, Hostetler located the trap in the failure to maintain what has been added. The second group does without the features that she says make Claude powerful.

She also described what teams get right. They begin with a real problem, usually the repetitive one that eats their day, since that is where the payoff is obvious and where adoption sticks.

The best version, by her account, "starts by zooming out." Every piece is kept clean and simple, and the pieces are then chained together. Hostetler described the chain as "automating the thing that triggers the automation that triggers your deliverables."